Hannah works in corporate development and has a median figure from past takeovers. She wonders whether she can simply multiply it by the earnings of the company she is valuing. The valuation-methodologies reference in the initiating-coverage skill (equity-research plugin, Anthropic's anthropics/financial-services repository) names three things to do when applying precedent transaction multiples, meaning ratios such as EV/EBITDA taken from past M&A deals, to a target company.

First, adjust for differences in transaction rationale, the reason each deal was done, such as market consolidation or strategic fit. Second, compare market conditions at the time of the deals with current conditions. Third, weight recent transactions more heavily. The same list reminds her that precedent multiples typically run higher than trading comps multiples because they include a control premium. Hannah therefore reviews each deal's motive, market setting and date before choosing her multiple.